To catch approval requests, a craft brewery's production planner opens a connection to each helper agent: one for hop ordering, one for tank scheduling, one for label printing. The number of open connections grows with every helper added.

One connection is enough for this purpose in Claude Managed Agents (beta, header `managed-agents-2026-04-01`). The session-level event stream at `/v1/sessions/{session_id}/events/stream` is called the primary thread. When a subagent needs something from the client, such as permission to run a tool call or the result of a custom tool, the server cross-posts the event to the primary thread. The event's `session_thread_id` identifies the session thread it came from.

Permission requests arise in two cases: under the `always_ask` policy, and under the `auto` policy when the server reaches no determination. The per-agent streams remain useful for examining a subagent's full reasoning and tool calls.